**Q: If part of the data-context-extractor template doesn't apply to our company, it should be deleted and not left half-empty, yes?**

Yes. The Customization Notes of the template, which belongs to the data-context-extractor skill in the data plugin of Anthropic's anthropics/knowledge-work-plugins repository, tell Claude to remove unused sections when generating a skill. The example given is: "If they don't have dashboards, remove that section."

Two related instructions appear in the same notes. Claude is told to fill all placeholders so that no `[PLACEHOLDER]` text remains in the finished skill. It is also told to keep the skill scannable by using tables and code blocks liberally.